# Code review: a cleanup job upgraded past Anthropic TypeScript SDK 0.122.0

The pull request raises the Anthropic TypeScript SDK from 0.121.0 to 0.122.0 (2026-08-27) and leaves this file-listing code unchanged:

```ts
let page = await client.beta.files.list();
while (page.has_more) {
  page = await client.beta.files.list({ after_id: page.last_id });
}
```

**Comment 1, blocking.** This loop depends on the old `BetaFileMetadataPage`, whose fields were `data`, `has_more`, `first_id` and `last_id`. In 0.122.0 the method's return type became `BetaFileMetadataPageCursor` (`PageCursor<BetaFileMetadata>`), which offers `data` and `next_page`. The `before_id` and `after_id` parameters of `FileListParams` were replaced by `page` and `ids`. Auto-pagination behaved the same before and after the release, so this form avoids the renamed fields:

```ts
for await (const file of client.beta.files.list()) {
  console.log(file);
}
```

**Comment 2, blocking.** The pull request description says that the job counts on `client.beta.skills.delete()` being refused for Skills that still have versions. That refusal ended with 0.122.0: the call now deletes the Skill along with every one of its versions. Please decide explicitly which Skills to delete before calling it. The result is typed `BetaDeletedSkill`, no longer `SkillDeleteResponse`.

**Comment 3, informational.** The description also asks why a shell script calling the API over raw HTTP still sees the older fields. The script sends `files-api-2025-04-14` and `skills-2025-10-02`, and requests with those headers continue to receive beta shapes. The SDK's `client.beta.files` and `client.beta.skills` dropped both headers in 0.122.0 and match the shapes of `client.files` and `client.skills`, apart from the `Beta` prefix on type names.